### Finding where a Claude Code Bedrock setup stall comes from

When Claude Code's Bedrock setup wizard times out waiting for AWS, work out whether AWS calls also freeze without Claude Code involved. A hang in the same shell points to the network, the proxy, or the AWS profile's credential helper, and you should repair that before anything else. The command for this check is `aws sts get-caller-identity`. Interactive authentication belongs ahead of the wizard: complete it first, with a command such as `aws sso login --profile myprofile`, and open the wizard afterward.